**Moving through a long conversation in the Claude Code CLI**

To reread the very beginning of a conversation while Claude Code is in fullscreen rendering (a research preview), press `Ctrl+Home`. To return to the newest message and have the view track incoming output again, which is called auto-follow, press `Ctrl+End`. For medium steps of half a screen, use `PgUp` going up and `PgDn` going down. The smallest of these movements, a few lines at once, comes from the mouse wheel. Claude Code itself processes all of this input, since the fullscreen conversation lives in the alternate screen buffer and not in the terminal's scrollback.